**Sharing a Claude Code conversation**

A developer who has worked through a bug with Claude Code may want to pass the conversation to a teammate. Claude Code gained a quick way to do this on July 7, 2025, when version 1.0.44 shipped a command for exporting a conversation for sharing. The command to enter in the session is `/export`.